`client.messages().batches().resultsStreaming(...)` in the Anthropic Java SDK takes a batch ID and returns a `StreamResponse<MessageBatchIndividualResponse>`, where each element is the result of one request in a Claude Message Batches API batch. Call it after the batch has ended. The pattern opens the response in a try-with-resources statement and walks the elements with `results.stream().forEach(...)`.

```java
try (StreamResponse<MessageBatchIndividualResponse> results =
        client.messages().batches().resultsStreaming(batch.id())) {
    results.stream().forEach(response -> {
        String id = response.customId();
        System.out.println(id);
    });
}
```